**There's an allow rule in our computers' Claude Code managed settings that's too generous. Can I delete it from the Enterprise Admin Console?**

The console can't remove allow rules that come from the computer's managed settings. You can limit the rule, though, because of the order in which Claude Code evaluates permissions. While a developer is signed in, a `permissions.deny` or `permissions.ask` rule is applied before an allow rule, and it doesn't matter whether each rule comes from the computer or from the console.

So add a deny or ask rule to your console JSON that covers what you want restricted. Claude Code applies it ahead of the computer's allow rule.